**We raise `output_config.effort` on hard turns and lower it on easy ones. Is that why caching never hits?**

Very likely. With tool use on the Claude API, a prompt cache miss on every request usually comes from one of three settings varying between requests: `tool_choice`, the thinking configuration, or `output_config.effort`.

The remedies differ. For effort and thinking, hold both the effort level and the thinking configuration constant for the life of a cached conversation, so pick your effort level up front and keep it. For `tool_choice`, you have two options: keep it stable, or place the `cache_control` breakpoint before the point where the variation occurs. Compare two consecutive requests and check all three settings, since more than one may be changing.